**If `disabled` shows as supported, is turning thinking off guaranteed to work?**

No. In the Claude API's beta Models API (`GET /v1/models`), the `disabled` and `between_tools` entries of `capabilities.thinking.types` describe the two types that turn thinking off; `between_tools` also returns short progress updates between tool calls as thinking blocks. Each entry is false exactly when a request sending that type gets a 400 from the model.

A true value means only that the type itself is accepted. The request can still be rejected for another reason, such as an effort level that the model does not allow with thinking off.

Also, `disabled` is true on a model that does not support thinking, so it cannot tell you whether a model can think. Read `capabilities.thinking.supported` for that.